**I thought key connectivity problems only hit API traffic. Would people using voice mode on Claude Enterprise notice anything?**

They can. On Claude Enterprise with a customer-managed encryption key (CMEK), messages in chat and messages in voice mode are both requests that store data under your key. If Anthropic can't reach the key, for example because your key management service (KMS) has an outage, those messages might still succeed for up to 1 hour. Past that point they fail, and they keep failing until Anthropic can reach your key again. A KMS incident that lasts beyond that hour therefore affects employees typing in chat and speaking in voice mode alike.